Within minutes of threat intelligence identifying a new supply chain attack, a remediation solution had been delivered. That example accompanies a broader result: response to zero-day and supply-chain attacks fell from days or weeks to a few minutes, with every affected asset identified, mitigation steps generated, and threat hunting launched autonomously. A claude.com case study attributes both to Kai, the cybersecurity company whose autonomous defense platform uses Claude as its analysis layer.